**Q: My MCP client is backed by Gemini. What do I map sampling's "required" mode to?**

Map it to `ANY`. In Model Context Protocol sampling, a server sends `sampling/createMessage` to the client, and SEP-1577 (Sampling With Tools, created 2025-09-30) let that request include a `toolChoice` param whose `mode` is `"auto"`, `"required"` or `"none"`. The proposal noted that the Gemini API's function calling modes include an `ANY` value that should match `"required"`. The wording is "should match", an expectation about how the two line up. Your client also needs to declare the `sampling.tools` capability before servers can send `toolChoice`. SEP-1577 is Final and preserved as history, so the current MCP specification governs actual requirements.